For a teaching session, a hospital registrar wants to circulate a case write-up to junior colleagues and also have an AI draft discussion questions from it. He wonders how to take out the details that point to the patient while keeping the account readable.

The Redacta plugin, listed on the Claude marketplace, handles this by substitution. It replaces patient identifiers and personal data, such as names, dates of birth and NHS numbers, with labelled tokens, which are placeholders that stand where the original values stood. According to Redacta's listing, the purpose is that the text "can be safely shared or processed by AI." Both of the registrar's uses match that description: the version containing tokens is the one he would hand to colleagues and the one he would give to the AI.